**Do browser results need any extra field compared with my custom tools' results?**

*I'm reusing the helper that builds `tool_result` blocks for my weather and database tools.*

Yes, one field. For the Claude API's browser use tool (`browser_toolset_20260801`), every `tool_result` must echo the marker found on Claude's `tool_use` block:

```json
"toolset_name": "browser"
```

The rule covers each result you return, whichever member tool was called, whether `navigate`, `read_page`, `screenshot` or another. Results with `is_error: true` are included, both for a call that failed and for later calls you skipped. Update your helper to add the field for browser calls. Return one `tool_result` per call in the next `user` message, since an unanswered call gets the next request rejected.